**For a test suite that takes 4 minutes, how many API requests does the async approach need? I'm picturing lots of polling.**

Three, in a typical Claude API conversation with `claude-opus-5-6`, a custom `run_tests` tool and the wait tool (the tool that lets Claude wait for a result).

1. You send the user's task, and Claude calls `run_tests`.
2. Right away, you send a `run_tests` result with `status: "running"`. Claude says that the tests are running, then calls `wait`.
3. Once the tests finish 4 minutes later, you send a result for `wait` together with a second `run_tests` result that has the outcome. Claude reports which test failed.

During the gap between requests 2 and 3, your application leaves the `wait` call unanswered. Claude can also end its turn while a call is running, so keep your loop going until no call is running.